Sending a written consent out and following up on who has signed both remain human or external tasks. The attorney reviews the draft and sends it via their own process, while returned signatures are tracked manually or by the user's document management process. A signatory checklist is supplied, but just as a place to start. Circulation and signature tracking are both listed among the things that the `/written-consent` skill in Anthropic's claude-for-legal corporate-legal plugin does not do.